**Everywhere else in my driver `ToolError` is recoverable. Is there any method where it isn't?**

Yes: the state report. The SDK browser toolset, a beta class in the Python and TypeScript SDKs, calls your driver's `_browser_state` method (`browserState` in TypeScript) to get the open tabs and recent changes. If that method raises any exception at all, `ToolError` included, the SDK raises `ToolsetUsageError`. Claude reads nothing from it, and the run stops. The tool runner doesn't catch `ToolsetUsageError`, so it reaches the code that called the runner. From an action member such as `navigate`, the same `ToolError` would become an error result that Claude reads while the run continues.